**A new tokenizer and roughly 30 percent more tokens**

The tokenizer, which converts text into tokens, is new in Claude Sonnet 5. For the same text it produces approximately 30 percent more tokens. That figure is not fixed: the exact increase depends on the content and on the shape of the workload. One practical effect in the Claude API is that a `max_tokens` limit tuned for Claude Sonnet 4.6 might truncate equivalent output on Claude Sonnet 5.